Calls to the Zoom Contact Center campaign SDK, used when embedding Contact Center in an external website, are not to be made ungated. The partner-built Zoom plugin for Claude, in Anthropic's knowledge-work-plugins GitHub repository, puts this first among the hard guardrails of its contact-center/web skill. The condition that every such call must sit behind is `zoomCampaignSdk:ready`.